List Tests is one of the two specialized skills that the Vanta plugin for Claude includes to start. It prioritizes failing compliance tests, and it can do so by framework, by cloud provider, or by status. The purpose of this prioritization is to let users know which failures to tackle first.